Exposure from a leaked Developer API key for Claude can be narrowed in time and in place. To shorten the period during which the key remains usable, give it a key expiration at the moment of creation, since the expiration can't be changed afterward. To restrict the places from which the key works, turn on the beta feature called IP allowlisting.